**How much did overtime actually drop at Montgomery County Food Bank once it started using Claude?**

Anthropic's customer case study reports that biweekly overtime for drivers and warehouse associates at Montgomery County Food Bank in Texas fell from 99 hours to 11. President and CEO Scott Burns credited that drop in large part to the shift analysis Claude supported. Overtime had built up because the food bank accepted every delivery time its 96 partner agencies requested. Claude analyzed routing and shift patterns, and the food bank then staggered start times so overtime no longer fell on the same few drivers. The case study describes fleet and operations costs as the clearest measure of Claude's effect so far.